**Q: I'm new to the Anthropic Ruby SDK's code. Where does something like `Anthropic::BedrockClient` come from, and what do I need if I add a helper of my own?**

The hand-written features live under `Anthropic::Helpers::*`. Short public names are alias shims, small files at the top of `lib/anthropic/`. For instance, `bedrock.rb` provides `Anthropic::BedrockClient` and `streaming.rb` provides `Anthropic::Streaming`. The other shims are `vertex.rb`, `aws.rb`, `bedrock_mantle.rb`, `google_cloud.rb`, `foundry.rb`, `input_schema.rb` and `mcp.rb`. For a new public helper, the repository's CLAUDE.md expects three additions alongside the implementation: a shim for the public name, its rbi/rbs type signatures (Sorbet and RBS), and a mention in `helpers.md`.